**Q: I got into programming for the puzzles. Has any senior engineer said whether coding agents killed that enjoyment for them?**

Niklas Gustavsson, Spotify's Chief Architect and VP of Engineering, had the same fear and said it did not come true for him. In an Office Hours conversation with Boris Cherny, the creator of Claude Code at Anthropic, he said he enjoys problem-solving enough to do competitive programming at times in his spare time, as "a fun mental exercise." He had been "pretty worried" that the new way of working would remove the hard mental challenge. His verdict was: "And for me, it's turned out that I was wrong." What he likes is solving problems, and the method he uses is not the most critical piece for him. He added that this is always going to be personal.